Tomasz is building a chat bridge for his robotics club but has no bot account yet, and he wants to see messages flow both ways using only a terminal. A Claude Code channel, an MCP server that pushes events into a Claude Code session, can be tested entirely with curl when its HTTP listener serves two paths.

`GET /events` is the outbound side. It holds an SSE stream open and writes each outgoing message, whether a reply from Claude or a permission prompt, as `data:` lines. `POST /` is the inbound side, where messages and approval verdicts enter.

```ts
const listeners = new Set<(chunk: string) => void>()
function send(text: string) {
  const chunk = text.split('\n').map(l => `data: ${l}\n`).join('') + '\n'
  for (const emit of listeners) emit(chunk)
}
```

He watches with `curl -N localhost:8788/events`. Channels are a research preview feature; Team and Enterprise organizations have to enable them explicitly.